`terraform.tfvars` in the Claude Gateway Terraform (Cloud Run) example of anthropics/claude-code is where the user sets `project_id`, `region`, `image_tag` and `oidc_client_secret`. The `image_tag` value is filled in after the image has been built and pushed. `oidc_client_secret` is required. Terraform uses it to create a secret and a version of that secret, and the Cloud Run service mounts the `latest` version. If the secret has no version, the deploy fails.